Panther's automated alert triage, powered by Claude in Amazon Bedrock, comes with two headline figures in Anthropic's case study of the cloud security monitoring company. Alert fatigue is reduced by up to 70% through automated triage, and alert triage and response times are up to 60% faster. The body of the case study states both numbers as upper bounds, using the words "up to."